An agent that can't start sessions and an agent that silently loses its web access can share one cause in self-hosted Claude Managed Agents. Releases after 0.14.0 leave web tools off by default. The failure to start affects agents that name one of the tools and keep it on, while the loss with no error affects the other agents. When upgrading from 0.14.0 or earlier, turn on web tools if agents rely on `web_search` or `web_fetch`.